**Can Claude interpret for me face to face?**

*My neighbor speaks almost no English. Can the Claude app help us have an actual spoken conversation?*

Yes, with live translation, a feature of the Claude mobile apps built for talking in person with someone who speaks another language. The two of you share one phone. As each person speaks, Claude shows the translation on the screen and also says it aloud.

The feature is in beta on Pro, Max, and Ultra plans, in Claude for iOS (iPhone only) and Claude for Android. Keep one limit in mind: Claude can make mistakes when it translates, so don't rely on live translation for medical, legal, or emergency situations.